A banker who is weighing a potential acquisition, preparing merger consequences analysis for a pitch, or advising a client on deal terms needs to know how the transaction changes earnings per share. That question calls for accretion/dilution analysis, covering pro forma EPS impact, synergy sensitivities and the allocation of the purchase price. Anthropic's GitHub repository anthropics/financial-services supplies a skill for this M&A work inside its investment-banking plugin, under the name merger-model.